**Q: I have a partial list with EFS ingest, read and verify accounts. Which Anthropic identities am I missing for our domain-restricted Google Cloud org?**

Four: maintenance, media-erasure, transcripts and review. Enterprise Frontier Safeguards (EFS, in beta) customer-owned storage on Google Cloud needs seven Anthropic accounts allowed when domain-restricted sharing is on. A policy writes each address with the `serviceAccount:` prefix:

```
serviceAccount:anthropic-efs-ingest@anthropic-storage-us.iam.gserviceaccount.com
serviceAccount:anthropic-efs-read@anthropic-storage-us.iam.gserviceaccount.com
serviceAccount:anthropic-efs-verify@anthropic-storage-us.iam.gserviceaccount.com
serviceAccount:anthropic-efs-maintenance@anthropic-storage-us.iam.gserviceaccount.com
serviceAccount:anthropic-efs-media-erasure@anthropic-storage-us.iam.gserviceaccount.com
serviceAccount:anthropic-efs-transcripts@anthropic-storage-us.iam.gserviceaccount.com
serviceAccount:anthropic-efs-review@anthropic-storage-us.iam.gserviceaccount.com
```

Domain-restricted sharing limits IAM grants to your organization's members, which is why these outside accounts must be named. Your project's own Cloud Storage service agent has to be allowed as well.